**Refresh token rotation and Claude Desktop managed MCP servers**

Refresh token rotation, in which the authorization server replaces a refresh token with a new one, needs a grace period to work reliably with Claude Desktop. For a managed MCP server, the authorization server should go on accepting the previous refresh token for at least 30 seconds. With no such period, a refresh request that receives no reply in time can end the user's sign-in.